A product manager describes her launch plan to Claude, expecting slides for Thursday's meeting, and a written document opens beside the chat instead. She is about to start a new conversation and retype everything.

A short correction in the same conversation is enough. If Claude makes the wrong kind of artifact (the work it builds and keeps open beside the chat), she says which one she wanted, for instance "make this a Claude Slides deck." If she needs something to open outside Claude, she can say "give me this as a file for PowerPoint."

A shared board for planning is requested by name in the same way: "Start a whiteboard to plan our product launch." That uses Claude Whiteboards, which is in beta and available on paid plans (Pro, Max, Ultra, Team and Enterprise).